**Q: I'm brand new to the Claude API and just want a key for myself. I found something called Retrieve API Key in the Admin API docs. Where should I actually start?**

A: Start in the Claude Console. Its API keys page is where you view or create your own API keys. The Retrieve API Key endpoint you found, `GET /v1/organizations/api_keys/{api_key_id}`, serves a different purpose: it is an Admin API endpoint intended for programmatic key management, meaning managing keys from code. It requires an Admin API key, looks up one key in the organization by ID, and never returns that key's secret value.